An architect is planning a farmers' market platform with two assistants, one for the growers who run stalls and one for the people who buy from them. She is drawing up storage and asks whose name each remembered fact should sit under.

The reference agents in Anthropic's anthropics/commerce-agents repository settle this for marketplace deployments. For the merchant agent, the memory subject is the operator's own business, keyed by its `merchant_id` through `memory_subject` in `merchant_agent/executor.py`. A shopper's facts are keyed by the shopper. So a grower's statement about how she runs her stall is stored under her business's `merchant_id`, while a buyer's facts are stored under that buyer. The merchant agent's extraction prompt in `merchant_agent/memory.py` also excludes anything about an identifiable customer.